**Q: We use Claude Platform on AWS with our own sandboxes. A coworker says self-hosted sessions support memory stores, so why can't ours attach one?**

Your coworker is right in general, but your platform is an exception. On Claude Platform on AWS, Claude Managed Agents sessions on self-hosted environments can't attach memory stores. The same gap exists on Claude Models on Google Cloud (Anthropic managed), where memory stores aren't supported for self-hosted sessions.

Where the combination is supported, attaching works exactly as it does for a cloud session: add an entry with `"type": "memory_store"` to `resources` when creating the session. In fact, `memory_store` is the only resource type a self-hosted environment accepts, so file resources aren't an option there. Memory stores are in beta.